Three fixes are worth trying when a Claude 4.6 family or Opus 4.7 computer use agent misses every click in the same direction. First, set `display_width_px` / `display_height_px` to the exact size of the resized screenshot instead of the native resolution. Second, shrink screenshots yourself to 1280x720 or with `compute_max_api_fit` (below), since an image over the API limits is downscaled silently. Third, put the text instruction before the image in the content array. Anthropic lists these for consistently offset clicks in "Best practices for computer and browser use with Claude" (May 13, 2026).

```python
import math

# 1568 for 4.6 family, 2576 for Opus 4.7
MAX_LONG_EDGE = 1568

# 1.15MP for 4.6 family, 3.75MP for Opus 4.7
MAX_PIXELS = 1_150_000

def compute_max_api_fit(native_w, native_h):
    """Compute the largest resolution that fits API limits
    while preserving aspect ratio."""
    aspect = native_w / native_h

    # Compute max dimensions from pixel budget
    h_from_pixels = math.sqrt(MAX_PIXELS / aspect)
    w_from_pixels = h_from_pixels * aspect

    # Apply long edge constraint
    if native_w >= native_h:
        w = min(w_from_pixels, MAX_LONG_EDGE)
        h = w / aspect
    else:
        h = min(h_from_pixels, MAX_LONG_EDGE)
        w = h * aspect

    # Never upscale beyond native
    w = min(w, native_w)
    h = min(h, native_h)

    return int(w), int(h)
```